`predefined_agents` occurs twice in a Claude Managed Agents (beta) `multiagent_20261001` config: once under `subagents` and once under `workflows`. The first names the agents a coordinator can spawn as subagent threads, and the second names those for workflow runs. The lists need not match. Below, in Python, an engineering lead has three subagent entries (a reviewer, a test writer and a copy of itself) but one workflow entry.

```python
multiagent={"type": "multiagent_20261001",
            "subagents": {"type": "enabled",
                          "predefined_agents": [reviewer.id, test_writer.id, {"type": "self"}],
                          "inline_agents": {"type": "disabled"}},
            "workflows": {"type": "enabled",
                          "predefined_agents": [reviewer.id],
                          "inline_agents": {"type": "disabled"}}}
```